**Q: Claude Code keeps hitting 529 errors and seems to retry really quickly. I'm new to this. Can I make it wait longer at the start?**

Yes. A `529` error means the API is overloaded, and Claude Code waits between retries using a backoff delay that starts at 500 milliseconds. `CLAUDE_CODE_OVERLOADED_RETRY_BASE_DELAY_MS` changes that starting delay, and raising it spreads the retries over a longer window while the API is at capacity.

```bash
export CLAUDE_CODE_OVERLOADED_RETRY_BASE_DELAY_MS="2000"
claude
```

The format is strict: whole milliseconds from 500 to 32000, in plain digits. Claude Code treats any other value, such as `2s`, `100`, or `40000`, as unset. The variable requires Claude Code v2.1.292 or later, and there are situations in which it has no effect.